**Timer reset on every event (Claude API streaming)**

Resetting the timer on every event is one of two fixes for a Claude API stream that times out while Claude thinks. The timer in question belongs to the client or to a proxy. Restarting it each time any stream event arrives keeps the countdown from expiring while events are still coming in. The other fix is to raise the timeout value on that client or proxy.